**To shut off someone's usage credits, I just send `null` as the amount, right?**

That does the opposite. In the Claude Enterprise Admin API's `POST /v1/organizations/spend_limits`, `null` removes the limit and leaves the member unlimited. To disable usage credits for the member, send `"0"`:

```json
{"scope": {"type": "user", "user_id": "user_01AbCdEfGh"}, "amount": "0"}
```

Apart from `null`, `amount` must be a non-negative integer written as a decimal string, expressed in minor units of currency, such as `"75000"`. A negative value, a fractional value, or anything that isn't a valid decimal string is rejected with a 400. The API is in public beta and works for organizations on Enterprise plans with usage credits enabled.